Creating a notification endpoint, managing it, and triggering a push notification with a custom sound are tasks that Claude can carry out on the Vybit notification platform. Vybit has its own word for such an endpoint: it calls each one a vybit. The Claude marketplace plugin that provides these endpoint and trigger functions is named Vybit Notifications.